The Anthropic SDK for Java follows a set of interop conventions summed up as "Kotlin source, Java callers". The rules that come built into the detekt linter have no way to express them, so checking this house style requires custom rules. In the anthropics/anthropic-sdk-java repository, those custom detekt rules live in their own module, named `anthropic-java-detekt-rules`.